# Design note: an "off" switch for the Compliance API

This note describes how an internal admin tool should handle disabling the Compliance API through the Claude API endpoint `POST /v1/organizations/compliance_settings`. The tool sends this body:

```json
{"state": {"type": "disabled"}}
```

## Confirmation text

Before sending, the tool tells the administrator what `disabled` does. It shuts off the Compliance API, and it also ends the capture of organization activity events. The text must state the exception too: Access Transparency events go on being captured while the Compliance API is disabled, and they appear in the Compliance API activity feed after the API is enabled again. Wording such as "all capture stops" would be wrong.

## Outcomes to handle

1. **The API was on and the request succeeds.** The Compliance API is now off.
2. **The API was already off.** A request for the current value succeeds without modifying the resource, so the tool treats it as a normal success.
3. **The request is refused.** If the organization has a feature that requires the Compliance API, a request that would turn it off can fail with HTTP 400 and the code `compliance_api_in_use`. The tool displays the error message, because it names the feature involved, and points the administrator to Anthropic support for help.

## Status display

The `state` field of the Compliance Settings reflects whether the Compliance API is enabled. The tool sets its on/off indicator from the `state` returned by a successful call. It does not flip the indicator at the moment of the click, because the disable request may be refused.